An async tool call on the Claude API can have more than one `tool_result` block, so it may still be unfinished when threshold compaction (beta, `compact_20260112` edit) inserts its summary, the `compaction` block. The test uses a single result: take the call's most recent `tool_result` that comes before the `compaction` block and read its `status`. If the value is `"running"`, the call counts as running at that block. Older results for the same call don't decide the answer.